**Why a user's extension is missing on another device**

Someone who adds a plugin, a skill, or a local MCP server in Claude Desktop on third-party (3P) on a laptop won't find it in effect on a different machine. The scope of a user-added extension is the single device where it was added. Claude Desktop keeps such extensions in the user's local data directory on that device.